Someone who is stuck on what agent to build, and who wants to avoid writing a new tool first, can start from a job that the available tools already cover. Six tool categories (`knowledge`, `schedule`, `memory`, `support`, `code`, `ops`) and five sub-agents (`researcher`, `verifier`, `classifier`, `writer`, `summarizer`) combine into ten such jobs, from drafting release notes to routing escalations. These ten one-line suggestions are the agent ideas for the existing tool library in the Agent SDK workshop, published as anthropics/agent-sdk-workshop.